An auction house's cataloging agent runs on `claude-opus-5-6`, and every worker in its background jobs turns out to use that model too, even for copying lot numbers. In Claude Managed Agents (beta, header `managed-agents-2026-04-01`), a dynamic workflow with nothing in `workflows.predefined_agents` defines all its agents itself. These inline agents use the model of the agent that the session runs. To give a run another model for some agents, create them first and list them, as in this Python example:

```python
extractor = client.beta.agents.create(
    name="lot-extractor",
    model="claude-haiku-5-5",
)

cataloger = client.beta.agents.create(
    name="cataloger",
    model="claude-opus-5-6",
    multiagent={
        "type": "multiagent_20261001",
        "workflows": {
            "type": "enabled",
            "predefined_agents": [{"type": "agent", "id": extractor.id}],
        },
    },
)
```

A run can then use listed agents, inline agents, or both. Amazon Bedrock doesn't support the `multiagent_20261001` type.